# Decision guide: which User Profiles type answers your question?

In the Claude API's beta User Profiles API, a user profile stands for one end customer registered by a platform. Some of its information comes from the platform and some reflects Anthropic's position, so the right type depends on the question.

**What has the platform said about this customer?** Look at `BetaUserProfileExternalUserDetails`. These details are the platform's statements about the entity, and Anthropic does not verify them. No field is ever omitted; one that the platform hasn't filled in reads `null`.

**How did the platform establish a recorded policy attestation?** Read `BetaUserProfilePolicyAttestation` and branch on `type`, which is `list`, `policy` or `unspecified`. Further types may be added, and one you don't recognize counts as `unspecified`.

**What do I send to record an attestation?** Use `BetaUserProfilePolicyAttestationParams`. It offers two variants, `BetaUserProfilePolicyAttestationListMatch` and `BetaUserProfilePolicyAttestationDefinition`, and its `type` is `list` or `policy` only.

**Where does the profile stand with Anthropic's enforcement?** That is `BetaUserProfileEnforcementStatus`, one of `unrestricted`, `pending`, `restricted` or `banned`. The set may grow, and an unfamiliar value is to be read as `restricted`.

**Where does the profile stand in a program?** A program is a set of capabilities or exemptions that Anthropic approves for the entity. `BetaUserProfileProgramStatus` is `active`, `pending` or `rejected`, and the `status` field of each program defines what those words mean there.

The value `pending` appears in both enforcement status and program status, which are separate types with separate value sets.